**Q: When I read an agent with Terraform, can I see which saved agents its workflow runs are allowed to use, and at what version?**

Yes. In the Anthropic Terraform provider (anthropics/terraform-provider-anthropic, in public beta), the `anthropic_beta_agent` data source reads a Claude Managed Agents agent. It exposes the list at `multiagent.multiagent_20261001.workflows.enabled.predefined_agents`. Predefined agents are saved agents that a workflow run's plan can use, and each one is resolved to a specific version. Every entry in the list carries two read-only attributes: `id`, a String, and `version`, a Number. Because both are read-only, the data source reports these values and does not set them.